**Q: My HubSpot contacts mostly have blank industry and employee counts. Am I right that lead-triage gets those from the company record instead?**

Yes. The HubSpot reference for the lead-triage skill in Anthropic's small-business plugin says `industry` and `numemployees` exist on the contact object but are almost never filled in, and that the contact's `company` field is usually empty. So the skill fetches the company associated with each lead and reads company fit there:

- `name` for the real company name
- `industry` for company fit
- `numberofemployees` for exact headcount
- `hs_employee_range` as the fallback when `numberofemployees` is empty

It falls back to the contact-level `industry` and `numemployees` only if the lead has no associated company at all.